HIPAA organizations that use the Claude API can export OpenTelemetry metadata, and SDK spans travel straight from the developer's environment to the developer's exporter. Each span matches the feature that generated it in zero data retention (ZDR) eligibility. These conditions accompany the overall status of OpenTelemetry export, which is ZDR eligible with restrictions for Covered Models. After delivery, the receiving service's own retention and access controls govern the data, outside Anthropic.